PDF page numbers, as displayed in a PDF viewer, are the ones to use when pointing Claude to a specific page of an uploaded PDF. The numbers printed on the document itself should not be used for this. If the viewer shows page 12 while the footer of that page says 8, the right number to give Claude is 12.